A bookkeeper, Helen, asks Claude to save a summary to Google Drive several times a day and is tired of confirming each one. Sharing is another matter: she never wants Claude to share a file at all.

The Google Drive connector's **Tool permissions** control each tool separately. Helen goes to her connectors at claude.ai/customize/connectors/yours, selects **Google Drive**, and finds **Tool permissions**. Tools that make changes start at **Needs approval**.

For the tool that creates files she selects **Always allow**, so Claude can use it without asking until she switches it back to **Needs approval**. For the tool that shares files she selects **Blocked**, which turns it off.

If Helen is on a Team or Enterprise plan, an Owner or Primary Owner can limit these choices, and Claude can still ask before a change even at **Always allow**.